An out-of-town attorney filing in an unfamiliar court hears from a colleague that the judge "likes things short" and considers going with that.

The brief-section-drafter skill in Anthropic's claude-for-legal GitHub repository tells Claude not to rely on preferences like this. Claude is to research the forum's local rules and the judge's standing orders for length, formatting, citation and filing requirements. On length specifically, the skill says never to rely on "what this judge usually wants" when the rule is checkable.

The drafting notes must cite primary sources, meaning the local rule number or the standing order section, so the attorney can look them up. Claude is also told to verify that those rules are current, because local rules change. The colleague's tip gives way to a cited rule that has been checked for currency.